**`error.details.error_code` for Delete RBAC Group**

`error.details.error_code` is the place in the response body where the Claude API's Delete RBAC Group endpoint reports its specific error codes. Those codes are `rbac_group_grants_owner_access`, `rbac_group_owner_access_unconfirmed` and `sandbox_egress_restricted`. They are not the only possible failures: the endpoint, like any Claude API method, can also return the general HTTP errors. Delete RBAC Group is open to Claude Enterprise organizations only.